**Q: Kindora Funder Discovery: how many tools, and what are they called?**

Eight tools appear on the Claude marketplace listing for Kindora Funder Discovery, a plugin that helps nonprofit leaders research funders from Claude. Their exact names, in the listed order, are:

```
search_funders
get_funder_profile
get_990_summary
get_foundation_grants
get_ntee_codes
get_funder_stats
list_tools
health_check
```

Five of the eight names begin with get_: get_funder_profile, get_990_summary, get_foundation_grants, get_ntee_codes and get_funder_stats. The remaining three are search_funders, list_tools and health_check. The marketplace listing presents these tools by name only, without parameters or individual descriptions.